A Docker disk that an agent's command filled can fill a second time, because the command can rerun once self-hosted Claude Managed Agents is back up on Docker Compose. Be ready to interrupt the responsible session at once and then clear more space. Bringing the stack back, after room has been made, takes two commands in the Compose directory, the first restarting PostgreSQL and the second starting the stack:

```bash
docker compose restart postgres
docker compose up -d
```